**Halting self-hosted work from a shell**

From a terminal, three variables are enough to stop a work item (a unit of work in a self-hosted environment) through the Claude API: `ENVIRONMENT_ID`, `WORK_ID` and `ANTHROPIC_API_KEY`. The first two fill in the path, and the key goes into the `Authorization: Bearer` header.

```bash
curl https://api.anthropic.com/v1/environments/$ENVIRONMENT_ID/work/$WORK_ID/stop \
    -H 'Content-Type: application/json' \
    -H 'anthropic-version: 2026-10-21' \
    -H 'anthropic-beta: managed-agents-2026-04-01' \
    -H "Authorization: Bearer $ANTHROPIC_API_KEY" \
    -d '{}'
```

This request reaches the beta endpoint named Stop Work.